**A teammate wrote our system prompt months ago and I haven't reread it. Does it matter before I bolt on a "call the advisor now" reminder?**

Read it first, because it can rule the reminder out. With the Claude API's advisor tool (beta), the executor model doing the task can consult a more capable advisor model, and the nudge is a user message your loop adds when no consult has happened yet. Look for restraint language, meaning anything that tells the executor to use the advisor sparingly, such as "reserve the advisor for genuine uncertainty." If such wording is there, leave the nudge out entirely. One instruction says to hold back and the other says to call now, so the two conflict.